# How Claude Code validates managed settings

Managed settings, the policy an organization enforces on developers' machines, are checked against a schema. When a managed settings file, MDM profile, registry value or server-managed payload fails that check, Claude Code proceeds in two stages. First it skips each individual entry it can repair, for example one invalid permission rule, and warns about each. Then it drops whatever value still fails, unless the key is one that fails closed.

## Failing closed

A key fails closed when an unreadable value is treated as the restrictive one instead of being discarded. From v2.1.282, this applies to top-level keys that have a single restrictive value, among them `allowManagedPermissionRulesOnly`, `disableAutoMode` and `skipDangerousModePermissionPrompt`. The key keeps that reading until the administrator fixes it, and the report states that the key `was present but invalid` and names the value in use.

Three cases are handled differently:

1. A `null` removes the key.
2. An invalid `disableAllHooks` in settings you deploy, a quoted Boolean included, is dropped with a warning. Enforcing `true` would unload your managed hooks too. An invalid value passed by an embedding host (an application that launches Claude Code) can still turn off user, project and local hooks.
3. For the other Boolean keys under the rule, the string `"true"` or `"false"` is read as that Boolean, and `/status` asks you to remove the quotes.

## Repairing blocks by field

Also from v2.1.282, four blocks are repaired field by field and not discarded whole: `permissions`, `autoMode`, `worktree` and `attribution`. An invalid lock inside one of them, such as `permissions.disableBypassPermissionsMode`, takes its restrictive value. An invalid `permissions.defaultMode` is read as `default`.